Halfway through a long shipping-label job, a developer sees the carrier reject requests. The client sends its API key in a form-encoded body, and the carrier receives a placeholder string instead of the key. Restarting would throw away the job's momentum.

In Claude Managed Agents (beta), the key is an environment variable credential in a vault: the sandbox sees a placeholder, and the real secret is substituted as requests leave. Its `injection_location` has two booleans, `header` and `body`. A placeholder in a disabled location passes through literally, so body substitution may be off.

Update the credential with `{"injection_location": {"body": true}}`. Updates merge field by field, so `header` keeps its current value. For a running session the change takes effect like a secret rotation: credentials are re-resolved without a restart, and the updated locations apply to the session's subsequent outbound requests.